Opaque strings keep appearing in the request log of a gateway that a florist network built for its delivery-routing agent. The developer hopes to decode them into agent names for a report.

They come from self-hosted Claude Managed Agents. With the Claude API as the inference provider (the service that answers model calls), the server sends IDs in the headers `anthropic-managed-agents-session-id`, `anthropic-managed-agents-agent-id`, and `anthropic-managed-agents-environment-id`. The gateway sees them because `ANTHROPIC_BASE_URL` names it: when that variable points to a proxy or gateway, the headers go there.

Decoding won't produce names. Your own server generates each ID, and an ID holds no name and no content. It does encode the time when the server created it. For readable labels, the report needs its own mapping from agent IDs to agent names.